Bedrock pricing guide is the name of an entry in the AWS Bedrock user guide, located at https://docs.aws.amazon.com/bedrock/latest/userguide/bedrock-pricing.html. AWS uses it as the pricing documentation for Amazon Bedrock. Developers running Claude on Bedrock's `bedrock-runtime` endpoint are pointed to it together with a different AWS resource, the Amazon Bedrock pricing page, which has its own address.